**How `deniedModels` entries match**

`deniedModels`, the Claude Desktop on 3P (third-party) key that turns models off (since version 20.10192.0), reads each string in one of four ways:

- `opus`, `sonnet`, `haiku`, or `fable` covers that whole family.
- `claude-opus-5-5` covers that version, with any date or provider prefix.
- `claude-opus-5` covers every 5.x version.
- Any other text covers only the model or deployment with exactly that name.

A deployment with a name of its own also goes by its `behavesAs` value, the `inferenceModels` attribute that names the Claude model behind an ID the app cannot identify.

```json
{"deniedModels": ["haiku", "claude-opus-5-5"]}
```